**I thought approving my workstation for Claude Science was a one-time thing, but I got asked again. When does that expire? And does sleep end the connection?**

Sleep doesn't end it for good. A machine connected with remote control that sleeps or goes offline can reconnect to your chat by itself, even days later, until you disconnect it.

Approval does lapse. You need to allow the machine again in these cases:

- The machine restarts.
- Your chat hasn't used it for three days. On a machine running Claude Code 2.1.358 or earlier, it's one day instead of three.
- Several of your chats are connected to it, in which case as little as four hours without use can be enough.